**Q: I'd hate for a customer to see our labor rate. Am I right that Claude for Manufacturing keeps rates off the document that goes out?**

You are right. The `quote-build` skill in the Claude for Manufacturing plugin has Claude assemble two documents: the customer-facing quote and an internal cost-basis sheet, which shows how the price was built. Labor, burden and margin rates are shown on the internal sheet and never on the customer-facing quote.

Rates are not the only thing excluded. The skill lists five kinds of content that the customer's quote must not contain: hours, ranges, rates, paths and basis labels.